Three columns of pass rates and costs sit on the screen of an engineer who builds a subtitle-translation checker. She ran the same samples at three reasoning depths and now has to tell her manager what the numbers mean.

The result of a Claude API effort sweep (the same requests run at different values of `output_config.effort`) is read as one of three curve shapes:

- **Flat:** quality holds as effort drops, so the lower setting does this workload's work.
- **Steep:** quality falls at the lower setting, so the higher one is earning its cost, and that is now a measured number instead of a fear.
- **Mixed:** some tasks flip between passing and failing across settings, and her report should name them.

On single runs, a gap of a task or two is within noise and should not decide the shape.